A structured memo with headings and flagged gaps does not count as written while the student's application of law to facts is missing. In the words of the `/legal-clinic:memo` template, "A memo where those blocks are still empty is a memo that hasn't been written yet," where the blocks are the `[STUDENT ANALYSIS]` prompts that hold the educational value. The legal-clinic plugin of Anthropic's claude-for-legal GitHub repository prints this reminder that the output is only a scaffold under the heading "What this memo is NOT".